`/ip-legal:portfolio`, the portfolio skill in the ip-legal plugin of Anthropic's claude-for-legal repository, does not replace an IP management system for multi-hundred-asset portfolios. The skill notes that Anaqua, CPA Global, Clarivate, Alt Legal and similar systems have direct registry feeds, deadline automation and annuity payment services. It describes itself as best suited for smaller portfolios, or for use as a lightweight layer that surfaces what the system of record shows.